**A connector's skill in Claude Code says something about a scan having no result. Do I wait it out, or is it broken?**

Wait a little first. When a skill from an MCP (Model Context Protocol) connector shows `scan of this skill has no result yet`, try again after a minute, and once more after 15 minutes. Should the message still be there, contact the connector's provider and ask them to look for causes, one example being a `.zip` archive, which is unsupported in these skills.

A different message, `scan stopped this version`, calls for a different response. In that case the step to take is to tell the connector's provider.